User profile IDs and programs are two reasons to link a cloud account in Anthropic's Verification Portal, and each points to its own organization. For sending user profile IDs, link from the organization that creates your user profiles. For a program, link from the organization that has it or is applying for it. When both reasons hold and two different organizations are involved, ask your account team which one to use.